The `handoff` skill in Anthropic's On-Call Kit, which instructs Claude on writing the weekly on-call handoff, works under the standing rules in the kit's `CLAUDE.md` file. It singles out rules 10 and 11: write for a fresh reader, and lead with what to do. The reason given is that the incoming on-call missed everything, so the handoff is their entire week's context. It must therefore arrive as "work they can start". In the skill's words, "Here's what happened" without "start here" is "a diary, not a handoff".